**My agent has to run shell commands and edit files. On whose machine does that happen with Claude Managed Agents?**

You decide that when you pick an environment. In Claude Managed Agents (beta), the environment is the setting that determines where an agent's tools and code run. They always run in a sandbox, which is an isolated workspace, such as a container, where the agent executes commands and works on files.

Two kinds are available. With a cloud environment, Anthropic manages the sandbox on its own infrastructure. With a self-hosted sandbox, you run it on infrastructure that belongs to you. So the commands run on Anthropic's machines in the first case and on yours in the second.